A patent drafting tool offers a "quick pass" toggle that lawyers flip in the middle of long sessions. The developer is choosing between changing effort for the whole request and changing it for a single message, and wants the difference in dollars.

Anthropic's October 2026 test measured both on a cached 101,000-token conversation, counting the prompt side of one request at list prices. A top-level effort change cost $1.02 on Claude Fable 5.1, $0.41 on Claude Opus 5.5, and $0.20 on Claude Sonnet 5.5. A per-message effort change cost $0.025, $0.020, and $0.010 on the same three models.

The gap comes from the prompt cache: the top-level change rewrote 81,000 tokens, and the per-message change wrote none. The test ran on the Messages API with no tools, adaptive thinking, the 5-minute cache, and automatic caching. For the toggle, the per-message change is the cheaper wiring.